Renewal done, ticket closed, thought a developer at a youth soccer league organizer. Yet the second Docker Compose machine still holds the expired certificate, and some pods on a colleague's Kubernetes install haven't moved past startup.

With a Claude Enterprise MCP tunnel, renewing the server certificate is followed by a separate step that puts the new certificate in use. The step depends on the install:

- **Helm:** Delete each pod that is still in `Init`, so that it restarts.
- **Docker Compose:** Copy the new certificate from the first host to any added hosts.

The developer shouldn't run the renewal on the second machine, because an added host only receives the copy. Once both installs use the new certificate, the remaining job is to correct what stopped the daily renewal. For research preview tunnels, this applies on release 3.0.0 or later only.